**If I paste an Etherscan link into Claude Code, the TRES Finance Plugin can put that transaction in my TRES ledger, correct?**

Correct. The `tres-explorer-tx-to-ledger` skill in the TRES Finance Plugin adds a blockchain explorer transaction to the TRES Finance ledger, and a user providing a blockchain explorer URL is one of the situations its description says it is for. Etherscan is not the only explorer named. The description also lists Polygonscan, Arbiscan, Basescan, Snowtrace and BscScan, and it ends that list with "etc.", so those six sites are examples and not a closed set.